**Q: We already require that local MCP servers ship with a signature and an SBOM. What's the next level of rigor?**

Stop at presence and you've only confirmed that the files exist, so the next step is verification. Check the signatures and build attestations on the Model Context Protocol server's artifact, for example with Sigstore tooling or with the attestation verification your registry provides. For the SBOM (software bill of materials, the inventory of what's inside), don't take the publisher's copy on faith. Generate your own from the artifact, for example with Syft or Trivy. Timing can be tightened as well. Some registries and runtimes are able to verify signatures when the server launches and not just when it's installed, which makes provenance a standing check in place of a one-time one.